"Do I have to type my Target password into the chat?" asks a retired schoolteacher who wants Claude to look at her shopping history. She also wonders whether Claude could end up buying something on her account.

With the Subtotal: For Shoppers plugin from the Claude marketplace, linking a retail account works differently from what she fears. Claude gives her a secure Subtotal Link, and she signs in to the retailer herself through it. According to the plugin's listing, Claude never sees her retailer password and can't place orders.

In practice she asks Claude to link her Target account, opens the Subtotal Link it provides, and completes the retailer sign-in on her own. Once the account is linked, she can ask Claude about her purchases from it.